**How slow can a client read through srt's proxy?**

About 5 KB/s is the rate below which Anthropic Sandbox Runtime (srt) counts a client as stopped, when the response is larger than the kernel's buffers hold. Reading shows only as the kernel's send buffer frees up, up to a megabyte or two at a time. Otherwise, slow or bursty reading costs the client nothing. Once movement ceases, the tunnel is closed 300 to 360 s later, and the same window applies to an incomplete request or one held back for a stalled upstream. This is the behaviour with `tlsTerminate`, srt's TLS termination option.